The Planday integration for Claude, an early-access listing in the Claude marketplace, has four core capability areas. Scheduling lets users view, create, assign and publish shifts by department, employee or date. Employees covers lookups of staff groups, roles and department structures. Absence is for checking live leave balances and reviewing policies. Compliance checks working-time rules on a schedule.